# Which Zoom Rooms endpoint do I call? Questions and answers

These answers follow the Zoom Rooms endpoint inventory, `rooms.md`, in the Zoom plugin for Claude from the anthropics/knowledge-work-plugins repository. Names in parentheses are operation IDs.

**Which call updates E911 digital signage?**
Use `PATCH /rooms/events` (`manageE911signage`). Listing digital signage contents is a separate call, `GET /rooms/digital_signage` (`listDigitalSignageContent`).

**How do I see or change the rooms a signage playlist is published to?**
Send `GET` or `PUT` to `/rooms/content/digital_signage/playlists/{playlistId}/rooms`. The same two methods on `/{playlistId}/contents` read and update the playlist's content items.

**Where is the playlist itself managed?**
Digital Signage library playlists are listed with `GET` and added with `POST` at `/rooms/content/digital_signage/playlists`. One playlist is fetched, updated or deleted with `GET`, `PATCH` or `DELETE` on `/{playlistId}`.

**What starts a calendar sync?**
`PUT /rooms/calendar/services/{serviceId}/sync` (`syncACalendarService`) starts it. Calendar services are listed by `GET /rooms/calendar/services` (`getCalendarServices`), and one is removed by `DELETE /rooms/calendar/services/{serviceId}` (`deleteACalendarService`).

**Does `deleteRoomProfile` delete a room?**
No, it deletes a device profile, through `DELETE /rooms/{roomId}/device_profiles/{deviceProfileId}`. On that path, `GET` is `getRoomProfile` and `PATCH` is `updateDeviceProfile`.

**How are device profiles created and listed?**
`POST /rooms/{roomId}/device_profiles` creates one (`createRoomDeviceProfile`), and `GET` on that path lists them (`getRoomProfiles`). Device information comes from `GET /rooms/{roomId}/device_profiles/devices` (`getRoomDevices`).